# Removed parameters on newer Claude models: sampling and thinking budgets

Two groups of request parameters in the Claude API are rejected by a number of newer models.

The first group is the sampling parameters: `temperature`, `top_p` and `top_k`. They are removed on Claude Opus 5.6, Claude Sonnet 5.6, Claude Opus 5.5, Claude Opus 5, Fable 5/5.1/5.2, Opus 4.8 and Opus 4.7. A request that includes one receives a 400, and the remedy is deletion. One narrow exception exists: before API version `2026-10-21`, Claude Sonnet 5.6 can accept a default value.

The second is the thinking budget, written `thinking: {type: "enabled", budget_tokens: N}`. The same list of models returns 400 for it. Adaptive thinking takes its place:

```json
{"thinking": {"type": "adaptive"}}
```

The Haiku models show the difference between versions. Claude Haiku 4.5 takes `budget_tokens` and an assistant prefill (an assistant message that begins the reply) on all API versions, but takes sampling parameters only on `2023-06-01`. Claude Haiku 5.5 refuses both the budget and the prefill. It also refuses every `top_k` and any `temperature` or `top_p` other than the default, and under `2026-10-21` it refuses all three regardless of value.

Deleting a rejected `thinking` object has a consequence on Claude Opus 5. That model thinks by default, so an absent parameter means adaptive thinking rather than none. To switch thinking off on Claude Opus 5, the request must send `thinking: {type: "disabled"}` with `effort` at `high` or lower. The same setting at `xhigh` or `max` returns 400.